A tool call waiting behind 10 busy workers on the self-hosted Claude Managed Agents Docker Compose stack completes once a worker picks up its session, so unused sessions have to give up theirs. This command reveals which sessions hold containers, and the stalled one won't appear since no container exists for it so far:

```bash
docker ps --filter label=cma-server.sandbox --format '{{.Label "cma-server.session"}}'
```

Archiving releases them. With the `ant` CLI pointed at the server, run the archive command once per unneeded ID, then reconnect to the chat:

```bash
ant beta:sessions archive --session-id <session-id>
ant beta:sessions connect "$SESSION_ID"
```